While reviewing a logistics agent built on the Claude Agent SDK, Hana searches for the place where the SDK library sends monitoring data to her team's collector. She cannot work out which process actually makes that connection.

The sender is the Claude Code CLI. The Agent SDK runs that CLI as a child process and communicates with it over a local pipe. The SDK produces no telemetry of its own; it passes configuration through to the CLI process as environment variables. OpenTelemetry instrumentation is built into the CLI, which records spans around each model request and tool execution, emits token and cost counters as metrics, and emits structured log events for prompts and tool results. The CLI then exports directly to the collector.

Hana's job is therefore to make sure that variables such as `CLAUDE_CODE_ENABLE_TELEMETRY=1` and `OTEL_METRICS_EXPORTER=otlp` reach that child process.